**Keeping outsiders from matching a federation rule on main**

Matching the main branch is not enough for an Anthropic workload identity federation rule, as people outside the project can trigger certain GitHub Actions events on main. Two measures address this. First, protect main, since whatever job a push to main starts will match. Second, restrict the rule to pushes by retaining the `event_name` claim next to `ref` in the `match` given to the Claude Admin API's `client.beta.organization.federation.rules.create` (Python SDK):

```python
match={"audience": "https://api.anthropic.com",
       "claims": {"repository_id": "<repo-id>", "repository_owner_id": "<owner-id>",
                  "ref": "refs/heads/main", "event_name": "push"}},
```